**Q: I've been copying `access_type="passthrough"` into every Claude API user profile I create. We sell a writing app, not API access. Is that fine?**

Drop it for those customers. On a user profile, `access_type` describes how the end customer relates to you. `"passthrough"` is for a customer that buys API access from you. A customer that uses your product, as your writing-app customers do, should have the field left out, which gives the default, `application`. In the Python SDK:

```python
# Uses your product: omit access_type
app_customer = client.user_profiles.create(
    name="Example Corp",
    external_user_details={"reference_id": "cust-123"},
)

# Buys API access from you
api_customer = client.user_profiles.create(
    name="Sample Ltd",
    access_type="passthrough",
    external_user_details={"reference_id": "cust-456"},
)
```